**Type checker flags `temperature` in my batch requests, but the code runs. Which one is right?**

I'm on the `anthropic` Python SDK 1.x and set `temperature` inside each request's `params` for `messages.batches.create()`. I assumed it was being silently stripped.

**Answer:** It isn't stripped. In 1.x, `temperature`, `top_p` and `top_k` were removed from the per-request `params` TypedDict, which is why the type checker complains. At runtime the SDK still forwards the key. A direct `messages.create()` call behaves differently: there the argument raises `TypeError`.

So a batch request that must keep the setting can leave the key in its `params` dict. Do that only when your code sends API version `2023-06-01`, the pinned model accepts the parameter (Claude Sonnet 4.6 does), and you depend on it. Otherwise delete it.